`terminal` is a `retry_status` type on `session.error` events in Claude Managed Agents (beta, Claude API), where `retry_status` says what the client should do next. It means the session encountered a terminal error and will transition to the `terminated` state. The other two types are `retrying` and `exhausted`. The object has a single field:

```json
{"type": "terminal"}
```